How much of an old eval log has to be renamed? A developer of a Claude-based concert ticket assistant has rows that use `id` for the case and `elapsed` for response time, and he has never written a list of metrics.

The report adapter in Claude Platform's hill-climbing workflow (`/claude-api hillclimb`, which improves an app over rounds against a fixed eval) forgives two of these. The case identifier in `results.jsonl` may be spelled `prompt_id`, `id` or `case_id`. If the loop's state file, `_state.json`, has no `metrics` list, the metrics are inferred from the union of all grade keys.

Performance keys get no such tolerance: they are read by exact name. His `elapsed` has to become `latency_s`, while `id` can stay:

```json
{"id": "case_04", "rep": 0, "grade": {"pass": 1}, "latency_s": 12.4}
```